# Worked example: writing a Claude Enterprise rollout objective

The first move in a Claude Enterprise rollout is a rollout objective, written before any setting is touched. A useful objective has two halves: what success looks like, and any constraints particular to the company or its teams.

Pluto, the fictional company in the Claude Academy course "Deploying Claude Enterprise with Confidence", shows the shape. It runs five business units: Retail, B2B, Payments & Trust, Platform, and Ops. Payments & Trust operates under financial regulation.

**First half, the ambition.** Every one of the five business units uses Claude in its daily work by the end of the quarter, measured as weekly active usage in each unit.

**Second half, the constraint.** Pluto gets there without a single security escalation from Payments & Trust.

Pluto has five units but states one ambition. A company of any size should name a single, specific company-wide ambition. Differences between units enter later, through rollout phasing and the audiences the company measures for, and not through per-unit goals.

The constraint is what settles trade-offs. When one choice would bring broad adoption sooner but risks a security escalation from Payments & Trust, Pluto takes the slower path, because the constraint must hold.

Not every mandate is as wide as Pluto's. Some companies want broad transformation, while others are enabling a specific team, a specific workflow, or a commitment leadership has already made. In either case the same five decisions apply (Structure & Identity, Access, Governance, Spend, and Visibility), and each one is held against the objective.